**Which two lengths should I measure in my case set so that token limits don't distort a Claude API eval?**

Measure your longest prompt and your longest plausible correct answer. Compare them against the configured context window and the `max_tokens` value your runner sends, and confirm that no case gets clipped by either limit.

The check is worth doing up front because truncation is easy to misread. A response that was cut off can look like the model choosing to stop, and a reader of the transcript may conclude that the answer was simply incomplete. If a response does hit `max_tokens` anyway, the runner has to surface it as `status: truncated` rather than as a wrong answer.